A self-check instruction is a line appended to a prompt that asks Claude to test its own result before it ends. With current Claude models (Claude 4.6 and later, and Claude Haiku 4.5) it catches errors reliably, most of all in coding and math. Fill the bracket with the criteria for your task:

```text
Before you finish, verify your answer against [test criteria].
```

Claude Opus 5 is an exception, and prompts for that model should leave such instructions out.